**`userConfig` in a Claude Code plugin manifest**

`userConfig` declares values that Claude Code prompts the user for when a plugin is enabled, which spares users from editing `settings.json` themselves. It lives in the plugin's `plugin.json`. Each key under it is an identifier built from letters, digits and underscores, and the first character can't be a digit.

```json
{
  "userConfig": {
    "api_endpoint": {
      "type": "string",
      "title": "API endpoint",
      "description": "Your team's API endpoint"
    }
  }
}
```